Six routes are open to an agent's shell under the base policy of the openshell-policy quickstart in the claude-quickstarts repository, and they are not all restricted alike. The policy ties four to the agent's own session but ties the two work item routes only to the environment. For that pair, separation from other sessions comes from the API rather than the policy: the API checks the session token, a credential the agent is able to read.